# Troubleshooting the Claude apps gateway: "you aren't in a group that can use this gateway"

**Symptom**

```text
API Error: 400 you aren't in a group that can use this gateway. Ask your administrator to add you to one
```

**Meaning.** Every upstream in `gateway.yaml` has a `groups` list, which restricts it to developers in the named identity provider (IdP) groups (Claude Code v2.1.314 or later on every gateway replica), and this developer matches none of them. The gateway doesn't send the request to any provider.

**Cause 1: the developer belongs to no listed group.** Add the person to a listed group in the IdP, or add an upstream without a `groups` list.

**Cause 2: a group name is misspelled.** Compare each entry with the value that the IdP puts in the groups claim, the same claim that `match.groups` reads. The two must be identical. Because the gateway never validates the entries against the IdP, a typo loads with no warning.

**Cause 3: the error starts in the middle of a session.** The gateway rereads group membership each time a token refreshes. When the IdP leaves groups out of a refresh, the developer has no groups from then on. With `oidc.allowed_groups` set, the session ends instead. Without it, requests go to an upstream that has no `groups` list, or fail with this `400` if every upstream has one.

For cause 3, check two conditions: the IdP's userinfo endpoint returns the groups claim, and `oidc.google_groups` isn't set. If both hold, have the gateway fill in the groups from that endpoint by adding one key to the existing `oidc` section:

```yaml
oidc:
  userinfo_fallback: true
```